When rebuilding a Message from a Claude Messages API stream, code must know where each content block belongs in the final `content` array. The block's `index` gives that position. Code also needs to know when a block opens, changes, and closes: the opening is signaled by `content_block_start`, updates arrive in any number of `content_block_delta` events, and the close is `content_block_stop`.